**A teammate told me every Zoom WebSockets app has to set `ZOOM_ACCOUNT_ID`, whatever kind of OAuth it uses. I've built a few Zoom apps and wasn't sure. Is that true?**

Not as the Zoom plugin for Claude describes it. The plugin's websockets skill, part of the partner-built plugin in anthropics/knowledge-work-plugins on GitHub, ties the requirement to one condition: Server-to-Server (S2S) OAuth mode. In that mode, `ZOOM_ACCOUNT_ID` is used for the account-level token grant for service apps. If your integration runs as an S2S app, look for the value in Zoom Marketplace under the Server-to-Server OAuth app credentials. The keys that the skill marks as required without a condition are `ZOOM_CLIENT_ID` and `ZOOM_CLIENT_SECRET`.